OpusClip's GTM (go-to-market) team built its Claude Code tools itself; they were not handed down from engineering, Anthropic's case study reports. "I've never written production code," said Franz-Josef Schrepf, Head of Enterprise Revenue and Partnerships. "But after a few weeks with Claude Code, I was building workflows that my team uses daily." Blake Umlauf went from BDR (business development representative) to GTM Engineer. Revenue Operations manager Patrick Donnelly automated manual renewal prep and now focuses on customer health scoring and pipeline automation.